**What tag goes on a diff for something we never actually ran? It's from an eval-based latency search on our Claude API workload.**

Tag it *proposed*. In a measured latency search, where many changes are weighed against each other on an eval, every lever gets a status in the options table: kept, dropped, can't tell or not tried. The tag on a diff follows from that status, and any change whose status is "not tried" is *proposed*. The reason it went untried makes no difference to the tag. A lever that ran out of budget, one above the cost limit and one that needs an eval all carry *proposed*. The other two tags, *measured* and *quality not checked*, belong to changes marked kept, dropped or can't tell.